**Do I hand the whole email object to `context.starEmail` in an email-agent listener?**

No, pass the email's `messageId`. In the email-agent demo from anthropics/claude-agent-sdk-demos, listeners are TypeScript scripts whose handler gets a `ListenerContext`, the object that carries out actions. Its email methods take an `emailId` string, and the example listeners fill that with the `messageId` field of the `Email`:

```typescript
await context.starEmail(email.messageId);
await context.addLabel(email.messageId, "client-sent");
```

The same `emailId` parameter appears on `archiveEmail`, `unstarEmail`, `markAsRead`, `markAsUnread` and `removeLabel`. The two label methods take the label as a second argument. In an `email_labeled` handler the email is nested inside the event data, so the call becomes `context.starEmail(data.email.messageId)`. Each of these methods returns a `Promise<void>`, and the examples await them.